`params.Messages`, on an `anthropic.BetaMessageNewParams` value, holds the conversation history as `[]anthropic.BetaMessageParam` for beta Claude API calls made with the Anthropic Go SDK. When `client.Beta.Messages.New` returns, the assistant's reply joins that slice through the response's `.ToParam()` method. The SDK has no `NewBetaAssistantMessage` function, which makes `.ToParam()` the round-trip route.

```go
resp, err := client.Beta.Messages.New(ctx, params)
if err != nil {
    log.Fatal(err)
}
params.Messages = append(params.Messages, resp.ToParam())
```